Claude Code can start running commands without asking a signed-in developer after an admin disables Auto mode. The trigger is a broad allow rule on the computer, `Bash` for example, which stays in effect beside the Enterprise Admin Console from version 2.1.337. In Auto mode and plan mode, Auto mode's check disregards such a rule and examines every command, but disabling Auto mode ends that check. An admin should therefore add an ask rule to the console's JSON when setting `permissions.disableAutoMode` or switching off **Allow Auto mode**.